Javier, an Owner on an education startup's Team plan, opens his Claude Code dashboard hoping to see merged pull requests. He gets a message instead: "GitHub app required. Install the GitHub app to view analytics".

The message belongs to contribution metrics, the public beta feature for Team and Enterprise organizations that tracks shipped code with and without Claude Code. It means the Claude GitHub App hasn't been installed yet. The fix is to install the app from github.com/apps/claude on the organization's GitHub account.

A related symptom has its own checks. When the app is authenticated but no data shows up, Javier should confirm two things: that the GitHub App is installed, and that his team has actually started using Claude Code. He should also allow up to 24 hours after setup for data to appear.